Diego wrote a script to add one rule to every team's Claude Code policy at his fintech company. In code review, a colleague noticed that each request contained only the new rule and asked what would happen to everything else.

The colleague was right to ask. The script uses the Claude Code Managed Settings API, which is in beta, to update Enterprise group configurations and the catch-all for members with no group configuration. That API replaces a configuration's stored settings with what the request contains, so a request holding only the new rule would replace the team's whole policy with that rule.

Diego's fix is to send each configuration's full settings, with the copied setting included, and to give every configuration its own request. The catch-all gets a request as well. The script needs an Admin API key, which only the Primary Owner can create.